**Q: What does "Request rejected (429)" mean in Claude Code, and why does mine not point to Anthropic's status page?**

The error means that your API provider, gateway, or proxy is limiting requests. One form of it reads:

```text
API Error: Request rejected (429) · this may be a temporary capacity issue. If it persists, check https://status.claude.com.
```

The trailing sentence tells you where to check service health, and it varies by provider. Configurations on Amazon Bedrock, Google Cloud's Agent Platform, and Microsoft Foundry name that provider's service status instead of the Anthropic status page. If you set a custom `ANTHROPIC_BASE_URL`, the message names the gateway host. A different ending is therefore expected on those setups.